# The M&A Transaction Table in the Market Researcher Plugin

Anthropic's GitHub repository anthropics/financial-services contains named workflow agents for financial-services work, one of which is the Market Researcher. Its agent plugin includes a competitive-analysis skill, whose main file is SKILL.md. A companion file, references/schemas.md, holds templates that SKILL.md does not show: an M&A transaction table, a scenario analysis table and a slide structure.

The first of these templates records mergers and acquisitions (M&A), with one deal per row. It appears in the file with placeholder values:

| Acquirer | Target | Date | Deal Value | Multiple | Rationale |
|---|---|---|---|---|---|
| Company A | Company B | MMM YYYY | $X.XB | X.Xx EV/Rev | [Strategic logic] |

Six columns describe each transaction. Acquirer and Target name the two companies. Date follows the pattern MMM YYYY, a month and a year. Deal Value follows the pattern $X.XB, in billions of dollars. Multiple holds the valuation ratio, and Rationale gives the strategic logic of the deal.

The Multiple column comes with an instruction of its own. Claude is told to state the methodology behind each multiple, writing it as "X.Xx EV/Revenue" or "X.Xx EV/EBITDA". EV stands for enterprise value, and EBITDA stands for earnings before interest, taxes, depreciation and amortization. A figure in that column therefore names the measure that enterprise value was divided by.

According to the repository's README, its agents draft analyst work product for review by a qualified professional, and every output is staged for human sign-off.